The `session` skill in the law-student plugin of Anthropic's claude-for-legal repository tells Claude to run a study session's questions one at a time. After each question, Claude is to explain why the answer is right or wrong. The skill also instructs Claude to flag which body of rules is involved whenever jurisdictions diverge on the point being tested.